**`MAX_TOTAL_SUBTASKS` and `MAX_CONCURRENT`**

`MAX_TOTAL_SUBTASKS` and `MAX_CONCURRENT` set the shape of the fan-out in Anthropic's orchestration-mode example for the Claude API, where a `Workflow` tool call launches subagents. The first limits how many prompts one call accepts. The second, 10 in the Python version, limits how many are in flight at once. Accepted prompts run through the journal, a local file of saved results. The PHP port of the example runs subtasks sequentially and ignores `MAX_CONCURRENT`.

```python
MAX_CONCURRENT = 10

subtasks = all_subtasks[:MAX_TOTAL_SUBTASKS]
```